# Design note: context management for a live pair-programming assistant

**Problem.** Sessions with the assistant, built on the Claude API, run for hours. The conversation has to remain inside the context window, and a smaller active context is desirable anyway, since response quality declines as a conversation lengthens. Compaction, which replaces older turns with a server-written summary, serves both ends.

**Requirements**
1. The user must never wait on a summary.
2. The latest exchanges must reach Claude exactly as written.
3. The assistant runs on a model with preserved thinking and returns thinking blocks, which should stay with the latest exchanges.

**Decision.** Use compaction on demand (beta). It is the kind intended for applications that cannot pause for a summary, must hold on to recent turns and their thinking, or need control over timing.

**Meeting the requirements**
- *Background compaction* covers the first. The summary request proceeds while the session carries on, and the application swaps the returned block in on arrival.
- *Keeping recent turns* covers the second. Only older turns are summarized. This option combines with background compaction.
- The third is achievable, but conditionally. The conditions for valid thinking in kept turns concern applications that return thinking blocks and use either option above. This design uses both, so the implementation must satisfy them.

**Rejected alternatives**
- *Compaction at a token threshold* (beta) suits teams that want the API to manage context within ordinary requests. It executes inside the request that reaches the threshold, so it has no background mode, and verbatim recent turns require pausing after compaction and reinserting them.
- *A summarizer in our own code* could run in the background, but thinking in the kept turns would fail the prefix check.